**Q: What is Adobe for Creativity in the Claude marketplace?**

Adobe for Creativity is a plugin listed in the plugins area of the Claude marketplace on claude.com. Its listing describes it in one line: "Brings together Adobe Creative Cloud tools for images, vectors, design, and video." Those four kinds of creative work are its stated scope.

The example uses in the listing show what that scope looks like in practice. They include refining headshots, making an Instagram story from a design library, resizing a video for YouTube Shorts, creating variations of a social post, batch editing photos, and cutting a highlight reel from a video. Each use is illustrated with a request written in plain language.